An engineer configuring a verifier for Claude Tag's Federated agent access may find that a detail in an IETF draft disagrees with what Claude Tag specifies for its signed identity token. In that case Claude Tag's identity token reference wins, and the verifier should be set up from its values. The draft in question is the one the token is based on: the Workload Authorization Grant specification, draft-carleton-workload-authz-grant.